**`type` in the workspace member delete response: fixed or variable?**

It is fixed. On the Claude API's Delete Workspace Member endpoint (`DELETE /v1/organizations/workspaces/{workspace_id}/members/{user_id}`), which takes a user out of a workspace, the response's `type` field names the deleted object type. For workspace members that value is always `"workspace_member_deleted"`, which is also the field's default. It stays the same whichever user or workspace you target, so code that handles a successful response can compare against that one string. The two fields that change from call to call are the strings `user_id` and `workspace_id`, which appear beside `type` in the same object.